Ten Google Cloud service APIs get switched on before any resource is created in the example deployment of Claude apps gateway on Google Cloud. They are `aiplatform.googleapis.com`, `artifactregistry.googleapis.com`, `sqladmin.googleapis.com`, `secretmanager.googleapis.com`, `iamcredentials.googleapis.com`, `iam.googleapis.com`, `compute.googleapis.com`, `servicenetworking.googleapis.com`, `run.googleapis.com`, and `container.googleapis.com`. Every name follows the pattern `<name>.googleapis.com`. The example passes all ten as arguments to a single call of the command that activates them, `gcloud services enable`.